# Worked example: a Claude Code reviewer that verifies its findings

A developer wants every issue raised in a code review checked independently. The task splits into parallel parts partway through, which is the situation nested subagents in Claude Code suit: a reviewer subagent finds the issues and dispatches one verifier subagent per finding.

**Depth.** The reviewer is layer one below the main conversation, and the verifiers are layer two. Claude Code permits three layers by default, so nothing needs configuring.

**Definitions.** The developer writes the verifier in the project scope, next to the reviewer, because nested subagents live in the same scopes as top-level ones. By default the verifier runs on the model of the reviewer that spawned it.

**Model choice.** Suppose the developer considers moving the verifier to a different model. A non-fork subagent's context window comes from its own model, not its parent's. A model with a smaller window would give each verifier that smaller window, whatever the reviewer has.

**Concurrency.** Claude Code also limits how many subagents Claude runs at once in a session. From v2.1.349 the default is 64 when the machine has more than 4 GB of memory and 32 when it has 4 GB or less. `CLAUDE_CODE_MAX_CONCURRENT_SUBAGENTS`, set to a positive whole number, replaces that default.

**Watching it run.** The review turns up five findings. In the terminal, the subagent panel beneath the prompt input shows a tree, and the reviewer's row reads `(+5)` while all five verifiers remain in the panel. Opening the reviewer's row lists its siblings and its direct children, with a path back to `main`.